**Need a complete curl for workspace rate limits on Claude Platform on AWS.**

This calls the Claude API's beta List Workspace Rate Limits endpoint:

```bash
curl https://aws-external-anthropic.$AWS_REGION.api.aws/v1/organizations/workspaces/$WORKSPACE_ID/rate_limits \
    -H 'anthropic-version: 2026-10-21' \
    --aws-sigv4 "aws:amz:$AWS_REGION:aws-external-anthropic" \
    --user "$AWS_ACCESS_KEY_ID:$AWS_SECRET_ACCESS_KEY" \
    -H "x-amz-security-token: $AWS_SESSION_TOKEN" \
    -H "anthropic-workspace-id: $ANTHROPIC_AWS_WORKSPACE_ID"
```

Six variables need values: `AWS_REGION`, `WORKSPACE_ID`, `AWS_ACCESS_KEY_ID`, `AWS_SECRET_ACCESS_KEY`, `AWS_SESSION_TOKEN` and `ANTHROPIC_AWS_WORKSPACE_ID`. The region is used twice, once in the hostname and once in the SigV4 signing option. By default, the response covers only the rate-limit groups and limiter types where the workspace has its own override. The query parameter `include_inherited=true` adds the values that the workspace inherits from the organization.